**`analytics.cost.list` arguments for a December 2026 tag report (Python)**

Called with these arguments, `client.beta.organization.analytics.cost.list` in the Python SDK returns December 2026's cost for each `cost_code` value across projects, chats, and sessions:

```python
client = anthropic.Anthropic()

rows = client.beta.organization.analytics.cost.list(
    starting_at="2026-12-01T00:00:00Z",
    ending_at="2027-01-01T00:00:00Z",
    group_by=["tags.claude_apps[cost_code]"],
    limit=1000,
)
```

`ANTHROPIC_API_KEY` must hold an Analytics API key. This Usage and Cost Analytics API report is in beta for eligible Claude Enterprise organizations.